**`getSessionJoinToken` in the Zoom Events API**

`getSessionJoinToken` is the Zoom Events API operation summarized as "Get ticket session join token by Event ID and Session ID". It uses GET and takes both IDs as path parameters. The partner-built Zoom plugin for Claude lists it under the Sessions tag in its Events reference, which also advises checking the Zoom API Hub operation page for the exact scopes before implementation.

```
GET /zoom_events/events/{eventId}/sessions/{sessionId}/join_token
```